Thirty-five numbered rules, collected under the title "Rules the code must keep", state what one sample codebase in Anthropic's claude-cookbooks GitHub repository has to do. That codebase is an invented shop service handling orders, stock, a catalog, coupons, payments, shipping, emails and reports. Its name is tinyshop, the rules are in its `RULES.md` file, and both are found in the folder `managed_agents/example_data/pr_review/tinyshop`.